An associate on a research desk has been handed coverage of an industry she barely knows, and her manager wants a broad write-up of it before they pick individual stocks to study. Her team already uses the equity-research vertical plugin from Anthropic's GitHub repository anthropics/financial-services, a bundle of skills, slash commands and data connectors for that line of work. Among its slash commands is one defined in `commands/sector.md`, whose header reads:

```yaml
---
description: Create a sector overview report
argument-hint: "[sector or industry]"
---
```

The description matches her task, and the argument hint shows what she should type after the command: the name of a sector or an industry. The repository's README states that its outputs are draft analyst work product for review by a qualified professional, so her manager still checks the result.